**Annotated Reference: `waypoints/assessment.json`**

Subskill 1 (Intake & Assessment) of the Prior Authorization Review skill, published in the anthropics/healthcare repository, produces two files. One is `outputs/audit_justification.md`, a detailed medical necessity justification for audit. The other is the consolidated assessment, `waypoints/assessment.json`, written at Step 8.

*Top level.* The file holds `request_id`, `created` (an ISO datetime) and `status`, which is set to "assessment_complete". Five blocks follow: `request` (member, service and provider), `clinical`, `policy`, `criteria_evaluation` and `recommendation`.

*Policy and criteria.* The `policy` block identifies the Medicare coverage policy applied, giving its ID, title, type (LCD or NCD), contractor and covered indications. Each entry in `criteria_evaluation` scores one policy criterion.

```json
"policy": {
  "policy_id": "...",
  "policy_title": "...",
  "policy_type": "LCD/NCD",
  "contractor": "...",
  "covered_indications": ["...", "..."]
},

"criteria_evaluation": [
  {"criterion": "...", "status": "MET/NOT_MET/INSUFFICIENT", "evidence": [...], "notes": "...", "confidence": 0-100}
],
```

*Recommendation.* The last block carries the decision, confidence as both a level and a score, the rationale, a count of criteria met in N/N form, and the documentation gaps.

```json
"recommendation": {
  "decision": "APPROVE/DENY/PENDING",
  "confidence": "HIGH/MEDIUM/LOW",
  "confidence_score": 0-100,
  "rationale": "...",
  "criteria_met": "N/N",
  "gaps": [{"what": "...", "critical": true/false, "request": "..."}]
}
```

The `decision` field lists DENY, but the skill's README says that in default mode the AI recommends APPROVE or PEND only and never DENY. The README also describes every recommendation as a draft that requires review and confirmation by appropriate professionals before it becomes final.